**How required tag keys behave in claude.ai and the API**

Required tag keys, those an organization requires on newly created projects, are treated differently depending on who acts. People in claude.ai may change the value but cannot remove it. A Claude Admin API key with the project tag scopes (beta) is able to remove it. The API gives no indication of which tag keys are required, so code can't learn that from its responses.